Tomás is building an internal dashboard for reviewers at a travel booking startup. He submitted a conclusion about some messages that Anthropic had flagged, then searched the returned JSON for the conversation text to show on a confirmation screen. He found identifiers and no text, and he suspected a bug in his parser.

His parser is working. In the Claude API, the beta Respond to Review Case endpoint returns a compliance review case, the `BetaComplianceReviewCase` object. It is a record of an organization's messages that Anthropic flagged and sent to that organization to review. The case lists the messages by ID and doesn't include their content. In the JSON, `transcripts` holds entries of this shape:

```json
{
  "item_id": "item_id",
  "user_profile_id": "user_profile_id"
}
```

Tomás can display these IDs from the case object, but message text won't come from it.